The canva-creator skill in Anthropic's small-business plugin tells Claude to redirect when an owner explicitly asks for a Canva version of an email, as in "can you make me a Canva version of the Jun 5 email?" Its scripted reply reads: "This skill keeps emails as text-only because the Canva email path produces placeholder graphics. If you want a Canva-designed email, build it directly in Canva and I can help you write the copy here."